**We're on Zendesk. Can it kick off Claude's classification itself, or must my code keep asking it for tickets?**

Your code doesn't have to do the asking if you use a push-based integration. In that arrangement the support ticket system, Zendesk being one example, is the trigger. It sends a webhook event to your routing service, which is your Claude-based routing script wrapped in a service. On receiving the event, the service classifies the intent of the ticket, such as a refund request or an order status question, and then routes it. The condition is that you expose a public endpoint for the webhook. Check which APIs your ticketing system provides before committing, because they decide whether push or a scheduled pull is the right fit.